An engineering manager at a game studio suggests two coding styles for her team's tools: one that pauses and waits for a player's answer when the server runs as one process, and another for servers spread across many processes.

The authors of Model Context Protocol (MCP) proposal SEP-2322, Multi Round-Trip Requests (created 2026-02-03, status Final), considered that split for elicitation, the server's way of asking a user for information. Developers would have picked a programming model by deployment type, with single-process servers keeping `await` semantics. The option was rejected because it would have added complexity to the developer experience and made switching between single-process and multi-process deployments harder.

For new tools, her team follows the one recommended style, where code cannot assume the same process handles both tool calls. SDKs MAY keep `await` for existing tools but SHOULD mark it deprecated. The current MCP specification remains authoritative.